**A transcript that remains on the remote host**

An administrator checking a remote host may find a transcript in the SSH user's `~/.claude/projects/` folder even though the user already removed that session in the app. This is how Claude Desktop on third-party (3P) behaves with SSH remote sessions: in-app deletion leaves the remote copy of the transcript untouched, and it must be deleted on the host itself.